Clearing is one of two events that end Anthropic's storage of a Security posture attestation in claude.ai, the record of how an organization stands on a security control. The other is Anthropic deleting the data along with the organization. Until one of them happens, the fields and the written comment are held, even after the attestation reaches its end date or ends automatically. One caveat applies: if an error occurs while someone clears or replaces an attestation, its comment might stay stored.